**claude.ai organization settings: where Enterprise admins are removed**

claude.ai organization settings, at https://claude.ai/admin-settings, is the place to remove an organization admin from a Claude Enterprise organization. The Admin API does not perform this action for Claude Enterprise, even though its members endpoints apply to these organizations through an Enterprise Admin API key. Claude Console organizations differ: there, the Admin API can remove admins with the right credential, apart from a few organizations where the request returns a 400 error.